A conference app uploads each event's programme PDF so that Claude can answer attendee questions. The programme is useless once the event is over, and the Java developer would like to give each one a limited lifetime at the moment she uploads it.

The Claude Files API, which stores uploads for reference by ID, has a parameter for this. In the Anthropic Java SDK, `expiresInSeconds` on `FileUploadParams.builder()` sets when the file expires. The value is a whole number of seconds, counted from the upload, and it ranges from 3,600 (1 hour) to 7,776,000 (90 days). Because the clock starts at upload, she works out the gap between uploading and the end of the conference and passes that, provided it falls in the range. A programme uploaded six months early could not be given an expiry that far away. The upload uses `client.files()` with no beta header, on SDK 2.56.0 or later.